`ProcessEnvironmentWork`, an AWS IAM action in the `aws-external-anthropic` namespace of Claude Platform on AWS, lets its holder poll for, acknowledge, heartbeat, stop, and post results on environment work items. Grant it only to principals that run self-hosted environment workers. The action is part of the `AnthropicSelfHostedEnvironmentAccess` managed policy, so a worker principal can receive it through that policy.